**MeisterTask MCP server: note tools**

The MeisterTask MCP server connects an AI assistant to a MeisterTask workspace, and many of the tools on its Claude marketplace listing concern notes. Their names start with `mt_notes_`. Apart from the tools for comments and discussions on notes, the listing shows these eight:

```
mt_notes_create
mt_notes_get
mt_notes_batch_get
mt_notes_list
mt_notes_delete
mt_notes_children_list
mt_notes_favorites_list
mt_notes_groups_list
```